**Q: Admin here. We hold Red Team Access in CVP. Can I give it to a developer from a different team?**

Not if that developer is outside the team named in your application. In Anthropic's Cyber Verification Program (CVP), the two organization-only tiers, Red Team Access and Specialized Access, restrict who an admin can add after approval: only members of the team that the application named are eligible.

Belonging to that team isn't sufficient alone. Each person you add also has to meet the tier's security requirements, and the total has to stay within the tier's limit. For people who qualify, no new application is needed; add them to the workspace (Claude Console) or the custom role (Claude Enterprise) that has the program.